**What's this pooled budget thing I saw mentioned for Claude Enterprise?**

It is a way for a group to share spending. A pooled budget gives a group one shared monthly amount that its members draw on as they use Claude. The feature is for Enterprise accounts, and the Claude changelog announced it under the title "A team can now share one monthly budget." In the spend limits dialog for a group, it appears as a monthly pooled budget shared by the whole group. Members keep their own individual limits alongside the pool, and each request counts against both.